# How to get a picture explainer with the eli5 skill

The eli5 plugin lives in the GitHub repository anthropics/claude-plugins-community. It contains a skill, also named eli5, whose instructions are written in the file `eli5/skills/eli5/SKILL.md`. The skill explains a topic as though the reader were a 5-year-old.

**Step 1: Choose a topic.** According to the plugin's README, eli5 can explain any topic. The README's own example is how DNS works.

**Step 2: Type the slash command.** A slash command is a command that begins with a forward slash. Type `/eli5`, then put the topic straight after it:

```
/eli5 how does DNS work
```

The skill's file receives the topic through its last line, `Topic: $ARGUMENTS`.

**Step 3: Or ask in ordinary words.** The slash command is one of two triggers named in the skill's description. The description also says to use the skill when a user "asks for a dead-simple picture explainer of how something works."

**Step 4: Know what to expect.** The skill gives Claude a one-sentence instruction: "Explain like I'm someone who knows nothing about this topic, using a HTML artifact with big pictures and few words." The intended result is therefore an HTML artifact in which large pictures carry the explanation and text is kept short. It is pitched at a complete beginner, with no background in the subject assumed.